Before a release, Ingrid wants her analytics plugin for Claude Code tested against its actual database connector, not canned replies. She considered deleting her stand-in files for the day.

`claude plugin eval` (Claude Code v2.1.269 or later) uses substitute MCP servers by default and offers two flags for real ones:

* `--allow-real-servers` starts the real process for each server she hasn't mocked, while mocked tools keep answering from their files.
* `--mocks off` ignores `mocks/` entirely and starts every server the plugin declares.

Her connector already has mocks, so `--mocks off` is the one that reaches it, with nothing deleted. Under either flag the server processes run as Ingrid, outside the run's sandbox, and their tools need an `--allow-tools` grant, which mocked tools on a substitute don't require.